**When 30-day retention belongs in another workspace**

To use Covered Models, the Claude models that require 30-day data retention unless the organization qualifies for zero data retention, a Legacy ZDR (legacy zero data retention) organization can turn retention on for a single workspace. The default workspace is not always the one to pick. A non-default workspace is the right target whenever the Claude Console states that retention for the default workspace is managed at the organization level.